A librarian preparing a staff demonstration needs a few realistic questions to show what a web research add-on for Claude is meant to handle.

The Claude marketplace listing for the Parallel Search plugin supplies three under "Try asking Parallel":

- "Find the original study behind the claim that it takes 66 days to form a habit. What did the researchers actually measure?"
- "Compare the free plans for Notion and Asana. How many guests does each allow? Cite both pricing pages."
- "Find the latest stable Python release. Quote the release date and link to the official announcement."

The first traces a popular claim to its study, the second compares two products and the third looks up a current release. Each asks for something her audience can check: the original study, cited pricing pages, or a quoted date and link.